**Q: If I share a Claude Code session transcript with a colleague to debug an odd response, does it hold enough to reproduce the request? I thought it only kept the messages.**

It holds more than that now. Claude Code 2.1.300, released on October 14, 2026, changed local session transcripts to also record each API request's system prompt, tools and parameters. The purpose is that a transcript you choose to share can reproduce a request exactly. So a local transcript written by 2.1.300 gives your colleague the system prompt, the tools and the parameters behind every request alongside the conversation. Those details are part of what you hand over when you share it.